How much of a rate limit is used, and when the window resets, can be read in the Python Agent SDK from the `RateLimitInfo` object on a `RateLimitEvent` message. The share consumed is a float from 0.0 to 1.0 in `utilization`, and the reset time is a Unix timestamp in `resets_at`; either can be `None`. Anything the CLI sent that has no dedicated attribute is still available in the complete dict stored as `raw`.

```python
def describe(info: RateLimitInfo) -> None:
    if info.utilization is not None:
        print(f"{info.utilization:.0%} used")
    if info.resets_at is not None:
        print("resets at", info.resets_at)
    print(info.raw)
```